`tool_result` images returned to the Claude API's `computer_toolset_20260801` toolset, whether full screenshots or zoom images, must already fit the model's image size limits. The API performs no downscaling and answers an oversized image with a validation error. Display dimensions are not something the toolset takes, either. For a screen larger than the limit, application code does two things and needs nothing more: it resizes every screenshot before returning it, and it scales the coordinates from Claude back to the original screen space.